**Q: So if privacy-legal's policy-monitor finds only advisable gaps in my proposal, its timing line says we can go ahead. Have I got that right?**

Yes. The direct query output of the policy-monitor skill (privacy-legal plugin, anthropics/claude-for-legal) ends its template with a Timing section that depends on how the gaps were classified. When the gaps are ADVISABLE, meaning the privacy policy is silent but not in conflict, the line is "Can proceed; update at next policy refresh." If any gap is REQUIRED, the line is "Policy update should happen before this goes live." A single REQUIRED gap is enough to trigger that second wording. Like every output of the plugin, the timing line is a draft for attorney review, not a legal conclusion.